An architecture firm's building-code assistant on Claude Opus 5.5 needs per-project chargebacks. The developer logs each response's `usage` fields but has only two rates in the spreadsheet, one for input and one for output.

With prompt caching, which stores repeated context for reuse, five list prices apply to Claude Opus 5.5. Anthropic used these in its September 2026 cache duration measurement, in USD per million tokens:

| Token type | Price |
| --- | --- |
| Input | $4 |
| 5-minute cache write | $5 |
| 1-hour cache write | $8 |
| Cache read | $0.20 |
| Output | $20 |

A project with 100,000 input tokens ($0.40), 200,000 tokens written to the 5-minute cache ($1.00), 2 million cache-read tokens ($0.40) and 50,000 output tokens ($1.00) comes to $2.80. Writing the same tokens to the 1-hour cache would cost $1.60 instead of $1.00. The $0.20 read price should not be copied to other models, because it differs by model.